**Build or reuse: do we need our own debugging dashboard for Claude Managed Agents?**

A proposal asked for two weeks to build an internal dashboard over session events. Before approving it, we compared its wish list with the Console session viewer, which Developers and Admins can already open.

*A readable conversation view.* The viewer's transcript groups activity by model request and includes thinking, tool calls with inputs and results, and streaming text.

*Export for offline analysis.* Copy and download-as-JSON both exist. With a filter active, the export contains the filtered result.

*Spend against budget.* Pressing `d` toggles the Inspector side panel, whose five tabs are Session, Events, Tools, Resources and Threads. The Session tab plots cumulative cost against the budget, next to the session's details and metadata. Per-thread cost is on the Threads tab.

*A picture of parallel work.* In multiagent sessions the timeline minimap draws one lane per thread. The Threads tab adds each thread's status and context size, a context-size chart for the current thread, and a way to switch threads.

*Tool health.* The Tools tab covers every configured tool with call counts, failures and median duration, and it can jump to any call.

*Raw payloads.* The Events tab shows per-event JSON in server order. Its Deltas view is limited to messages that streamed while the page was open.

Every item on the list had a match. The remaining gap was audience: colleagues who are neither Developers nor Admins cannot use the viewer. We agreed to send them downloaded JSON on request and shelved the dashboard.